Extra fields are how undocumented response properties show up in the Anthropic Python SDK, whose responses are Pydantic models. A single extra field is read as an attribute, for example `response.unknown_prop`, where `unknown_prop` stands for the property's name. All of them together are available as a dict from `response.model_extra`.

```python
from anthropic import Anthropic

client = Anthropic()

response = client.messages.create(
    model="claude-opus-5-6",
    max_tokens=1024,
    messages=[{"role": "user", "content": "Hello"}],
)

print(response.model_extra)
```